Image ads, video ads and document ads for LinkedIn can be built from Claude, along with campaigns and lead generation forms, which Markifact's listing calls lead gen forms. None of these changes goes ahead before the user has approved it. Those claims appear in the Claude marketplace listing, which credits the building to Markifact's LinkedIn Ads MCP, used by the plugin named LinkedIn Ads by Markifact.